A `PATH` wrapper, meaning a launcher that stands in front of the `claude` command on `PATH`, has a limited reach in Claude Code. It can't intercept the background service or the agent view sessions that the service hosts. Those processes start from the direct path of the Claude Code binary and never look up the name `claude`. Covering them takes the `CLAUDE_CODE_PROCESS_WRAPPER` environment variable (v2.1.208 or later) or the equivalent `processWrapper` setting (v2.1.210 or later), set to the launcher's absolute path. On Windows the variable is ignored.